No simulation exists for how hard a casting will be to machine, so a veteran toolmaker rates each candidate design from experience. A younger engineer assembling the comparison worries that these ratings don't belong next to finite-element results. The trade-study-report skill in the Claude for Manufacturing plugin accepts them: a score based on engineering judgment is legitimate input. The condition is that Claude says so explicitly, marking the cell as judgment. According to the skill, such a score stops being legitimate the moment it is presented as though it came from analysis. An entry such as "Machinability 3 of 5, J. Okafor", labeled `judgment`, shows the form. The toolmaker's ratings stay in the matrix, and readers can see that a person supplied them rather than a simulation or test.